**I maintain hook scripts for my team. My recollection is that Claude Code shipped its session start and session end hooks together in one release. Is that so, and where does the prompt hook fit?**

They shipped separately. Between versions 1.0.54 and 1.0.85, Claude Code added these three hook events in three different releases. The first was the `UserPromptSubmit` hook in 1.0.54, a release that also added the current working directory to hook inputs. The `SessionStart` hook, meant for new session initialization, followed in 1.0.62. Its counterpart, the `SessionEnd` hook, was not introduced until 1.0.85. The prompt hook is thus the oldest of the three, and `SessionEnd` is the newest.